# Upgrade checklist: the five breaking changes in Claude Code 2.1.347

Claude Code 2.1.347 was released on December 14, 2026 with five changes marked as breaking. Check each one against your setup.

- [ ] **Do you set `CLAUDE_CONFIG_DIR`?** With that variable set, instructions in `~/.claude` stopped loading. To keep them, add `@~/.claude/CLAUDE.md` to the `CLAUDE.md` in the config directory, and link that directory's `rules` to `~/.claude/rules`.

- [ ] **Do you rely on your own root or intermediate certificates?** TLS began refusing trusted ones that lack the certificate authority marking or that are limited to another use. Reissue them, then remove old copies.

- [ ] **Do your workflows run commands through `xargs`?** Bash allow rules such as `Bash(rm *)` and `Bash(sed *)` stopped applying when `xargs` is what runs `rm` or `sed`. Those commands ask for permission, or are refused in `claude -p`.

- [ ] **Do you run an Agent SDK app or Claude Code GitHub Actions?** A Bash command that only reads, but uses shell syntax such as `$` or brackets, started needing either the app's permission or a `Bash` allow rule.

- [ ] **Do you use `--nested-model-access` on a self-hosted runner with server-managed settings?** In 2.1.347, an older Claude Code started inside such a session was refused, and the fix was to update it or turn the option off. That behavior was replaced a day later. Version 2.1.348 (December 15, 2026) made the option work as it did in 2.1.346, which means no nested model access under server-managed settings or Anthropic-managed git.

Run `claude --version` to see which version you have installed.